# Design note: a publishing job for organization Plugins

**Purpose.** The job ships updates to Plugins owned by a Claude Enterprise organization. For each Plugin it calls the Claude Plugins API's Create Plugin Version endpoint, `POST /v1/organizations/plugins/{plugin_id}/versions`, uploading the new version's files. Its input is a list of Plugin IDs, each prefixed `plugin_`.

**Pacing.** The endpoint's rate limit is 60 requests per minute, counted per organization. Every Plugins API request that creates, changes, or deletes something shares that limit, so the job cannot assume the full 60 are its own. It queues uploads and leaves room for other write traffic from the same organization.

**Outcomes.** The job distinguishes three results, reading error codes from `error.details.error_code`:

- *Success.* The response holds the stored version. Whether members receive it depends on pinning: the new version becomes the served one unless the Plugin's served version has been pinned. The job therefore reads the Plugin back and records which version it serves.
- *503 `registration_pending`.* The version was stored but cannot be used yet. A later version create on that Plugin completes it, so the job schedules another create for the same Plugin, which also counts toward the shared limit.
- *409 `skill_name_taken`.* For a Plugin in the organization's library marketplace, a version is refused if it adds a skill with the name of an organization skill that the Plugins API does not list. The job copies the name from `details.skill_name` into its report and stops work on that Plugin until a person resolves the conflict.

**Reporting.** Each run lists "stored" and "served" in separate columns, because a pinned Plugin can have a newly stored version that members are not being served.